A regional theater's new general manager tries to reapprove a rehearsal-notes summarizer and is refused. The vendor asks about the theater's plans and needs a next step for either answer.

The app bills through linked billing in Claude Platform OAuth (beta). The error was `user_profile_already_linked`, starting `This user profile already has an active connection`: the theater's user profile is tied to another Claude organization.

- **The theater stays where it is.** The vendor keeps the existing connection. If an approval is still needed, someone holding the Admin or Billing role in the linked organization gives it, using the same profile.
- **The theater wants a different organization.** The vendor follows the procedure for moving a customer to another organization.

The question comes first because unlinking the profile stops billing the theater.